**Quick check: the brief-writing skill in the Automations.app UGC plugin won't reach out to creators on my behalf, correct?**

Correct. The `ugc-creator-brief` skill in the UGC Video Ads Skills - Automations.app plugin works without contacting or booking creators, as its Claude marketplace listing states. Its role is to prepare a clear production brief for a creator of user-generated content (UGC). That brief includes the deliverables, proof, talking points, filming instructions, review and usage rights. Getting in touch with a creator and booking them are steps that the skill leaves out, so you handle those separately from the brief it prepares.